**What rule should my team agree on for accepting or rejecting tweaks while we run evals to make our Claude-powered app cheaper?**

Agree on three adoption gates and register them before the first round of the search. The goal is lower cost at equal-or-better quality, so a candidate has to clear all of these:

1. **Quality band:** its score on held-out cases stays within a named band of the incumbent, meaning the configuration you run now.
2. **Cost margin:** it is strictly cheaper by more than a margin you registered.
3. **Mechanism:** the cause of savings you predicted shows up in the measurements.

A strong result on one gate cannot make up for a miss on another. A single failed gate rejects the change, and the incumbent stays in place.